**On our Team plan I tried `claude mcp add --web` with a server that's verified in the directory, and claude.ai shows "Request." I expected verified ones to just connect.**

Being verified isn't enough on Team or Enterprise plans when your organization hasn't added that listing. For such an address, claude.ai displays a **Request** button or a note saying who can add the connector.

If you're allowed to add connectors, add and connect it from the listing, and the command finishes once it's connected. If not, click **Request** or ask an Owner. Should the Claude Code command still be waiting, press Enter, and it exits with a message containing `claude.ai doesn't list`. After your organization has added the connector, run `claude mcp add --web` again. These plans need Claude Code v2.1.332 or later.